**I figured attaching our key only changes encryption. True?**

*I want to give the other admins a heads-up only if something they'd notice could change.*

Send the heads-up. Attaching a customer-managed encryption key (CMEK), which is a key in your own cloud that Anthropic uses to encrypt certain data at rest, can also turn on Access Transparency. The scope may be a single workspace, or it may be your whole organization, so don't assume the effect is confined to one workspace.

Read up on Access Transparency before you attach, because an attached key can't be removed or replaced. Your note to the other admins could also mention that some features may turn off or change with CMEK, depending on which Claude product you use.